**Q: I run a small recipe blog. A reader told me she asked Claude about one of my pages and it went and read it. What visited my site, and do I get any say in that?**

That visit may have come from Claude-User, the agent Anthropic uses to support people who are using Claude. When someone asks Claude a question, it may access websites under the Claude-User name. You do get a say: Claude-User exists as a separate agent so that site owners can control which sites are reachable through these user-initiated requests.

Consider the tradeoff before turning it off. If you disable Claude-User, Anthropic's system can no longer retrieve your pages in response to a user's query, and that may reduce your blog's visibility in user-directed web search.